**Before I write my own token counter to kill runaway Claude Managed Agents sessions, is there anything built in?**

There is: the session budget. It is an optional hard spend ceiling that you set when you create the session. While the session works, the platform continuously prices everything it consumes at public list rates. That running total is the session's "list cost." Once list cost reaches your cap, the platform stops issuing new model requests for the session, so your code doesn't have to do the counting or the stopping. Decide on it up front, because a budget can only be attached at session creation. It also bounds new work rather than stopping exactly: the model request that crosses the cap still completes.